**Worked example: identifying Anthropic's first-party cookies on claude.ai**

Priya, curious about what her browser holds, opens its cookie list for claude.ai and picks four names: `sessionKeyV2`, `lastActiveOrg`, `cai_touch` and `user-sidebar-visible-on-load`. All four are first-party, meaning that Anthropic sets them itself, and all four are necessary cookies, which cannot be refused.

**`sessionKeyV2`** is for authentication and expires after 1 hour. It has two siblings with the same purpose: `sessionKey`, which lasts 1 month, and `activitySessionId`, which lasts 12 hours. The three apply to anthropic.com, claude.ai and console.anthropic.com.

**`lastActiveOrg`** is a preferences cookie used on anthropic.com and claude.ai. `console-sidebar-expanded` covers the same two domains, while `CH-prefers-color-scheme` covers those two and console.anthropic.com. Each first-party preference cookie has a lifespan of 1 year.

**`user-sidebar-visible-on-load`** belongs to the preferences group too, so it also lasts 1 year. It is the only one of the four preference cookies limited to claude.ai.

**`cai_touch`** serves security, applies to claude.ai alone and lasts 1 year. The other first-party security cookies are `__ssid` (13 months, on anthropic.com and claude.ai), `anthropic-device-id` (10 months, on claude.ai and console.anthropic.com) and `anthropic-consent-preferences` (1 year, on anthropic.com and claude.ai). Priya notes that the last one is listed under security, despite the word "preferences" in its name.

Her result is one authentication cookie, two preference cookies and one security cookie.